Before meeting one rep, a sales manager can get 2–3 talking points based on that rep's Common Room numbers, together with five recent actions and the applicable coaching flags. The same briefing shows current figures next to the previous period, a one-line trend across 8 weeks in which absent weeks count as 0, and the top plays, taken from `records` grouped by `["segment"]` over the last 4 weeks. This is the 1:1 prep output of manager-report, a skill in the Common Room plugin.